Before queuing 50,000 requests built from one template, send a sample through the regular Claude Messages API to confirm that the input is constructed correctly. Skipping this step means a mistake in the template surfaces late, because validation errors arrive only after every request in the batch has finished processing. The delay comes from how the Message Batches API works: it validates each request's `params` object, the holder of the Messages parameters, asynchronously.